**Requesting one day of chat project activity**

To see what happened in an organization's Claude chat projects on one particular day, express that day in UTC as YYYY-MM-DD, for example 2026-05-14. The earliest day accepted is 2026-01-01. That value goes in the `date` query parameter of `GET /v1/organizations/analytics/apps/chat/projects`, the beta Get Chat Project Usage endpoint of the Claude API (Claude Enterprise plan, `read:analytics` key scope). Leave out `starting_date`, which begins a date range, because the two parameters are alternatives.

```bash
curl "https://api.anthropic.com/v1/organizations/analytics/apps/chat/projects?date=2026-05-14" \
    -H 'anthropic-version: 2026-10-21' \
    -H "Authorization: Bearer $ANTHROPIC_API_KEY"
```